**One level deep, up to 20 agents**

Between 1 and 20 entries, nested no more than one level: those are the limits on the agents a Claude Managed Agents coordinator can list, so a listed agent may not list further agents itself. They apply to the flat `multiagent` roster. In Anthropic's road trip planner quickstart the roster holds the reviewer, and choosing another model in the picker changes only the planner. The reviewer keeps the model stored in its file:

```markdown
name: Plan reviewer
model: claude-opus-5
```